**A call that matches the schema and is still rejected**

The value "PE 46196" is a valid string, so a tool schema that types a license number as a plain string with no pattern accepts it. A backend validator requiring PE- followed by five digits rejects the same value. This gap opens when the schema is written by hand and drifts from the validation code. Keeping one set of rules closes it: define them in the validator, typically Pydantic for Python or Zod for TypeScript, and derive the `input_schema` from there. The Messages API's strict tool use depends on this, because `strict: true` holds Claude only to what the schema says.